**Q: I grouped our Claude token usage by Slack channel, and some of it has no channel. I assume everything null simply didn't come from Slack?**

That assumption is only partly right. In `GET /v1/organizations/analytics/usage` (Get Token Usage By Dimension, in beta on the Claude API), `group.slack_channel_id` gives the Slack channel that the usage originated from, with values such as `C0123ABCDEF`. It is populated only when `slack_channel_id` is in `group_by[]`.

With that grouping in place, a null can mean any of three things:

- The usage happened outside Slack.
- It is usage of Claude Tag, the Claude product in Slack, for which no channel was recorded.
- It was recorded before channel attribution was enabled.

So null usage can include real Slack activity, and the named channels may not account for all Claude Tag usage.